Say a session on a self-hosted Claude Managed Agents server is reviewed by Monday's risk detection check and then changes on Monday evening, after that check has run. The change puts it among the sessions modified since the last check. Tuesday's run therefore reviews it next to any brand-new sessions, because picking up both new and changed sessions is the job of the daily check.